Resend, the email plugin in the Claude plugin marketplace, carries the developer tier Verified. The marketplace explains what this tier means: "Verified plugins come from developers whose identity Anthropic has verified." The label therefore describes the developer behind the plugin, whose identity Anthropic has confirmed. The plugin itself offers agent skills for sending and receiving emails with Resend.